The Zoho CRM connector for Claude, which links Claude to Zoho's cloud sales and customer platform, shows four tools in its Claude marketplace listing. Each name begins with the prefix `ZohoMCP_`. The full names are:

```
ZohoMCP_executeTool
ZohoMCP_getFeatures
ZohoMCP_getSchema
ZohoMCP_listTools
```